**We're still on a Supersei trial. I assume the Claude connector needs a paid plan?**

It does not. The Supersei CRM connector works with any Supersei plan, and its Claude marketplace listing explicitly includes trials, so your team can use it before choosing a paid plan. Should you decide to stop, you can disconnect it at any time, and there are two places to do so. One is from Claude itself, and the other is from Settings > API keys. Either route is available whenever you want to end the connection.